**How long a Claude apps gateway keeps spend counters and admin audit rows**

Year-over-year reporting needs twelve full months of data along with the month in progress, so a Claude apps gateway keeps `spend` counter rows for 13 months by default before sweeping them. Rows in `admin_audit` follow a separate schedule, measured in days, and are removed after 365 unless configured otherwise. Both periods are adjustable under `admin` in `gateway.yaml`: the first through `spend_retention_months`, the second through `audit_retention_days`.

```yaml
admin:
  spend_retention_months: 13   # default
  audit_retention_days: 365    # default
```